**Does an empty `incomplete_content` prove the response stopped at a clean boundary?**

*I want a metric for "paused mid-block" versus "paused between blocks" with Claude's Resumable Messages beta.*

No, the empty list is ambiguous. At `max_tokens` or the server timeout, `incomplete_content` normally shows the unfinished block from its start, under a type such as `incomplete_text`. It comes back empty in two situations. One is the clean case, where the response stopped between blocks and nothing was in progress. The other is a stop inside a `redacted_thinking` block, which has no incomplete type and therefore gets no item in the list. A metric built on emptiness alone would count those `redacted_thinking` stops as clean boundaries, so label that bucket to cover both cases.